A developer building a code-review bot edits its agent definition to name a newly released Claude model. Saving the agent is rejected:

```text
model is not supported
```

On a self-hosted Claude Managed Agents server whose `inference.provider` is `anthropic` (the Claude API) or `bedrock` (Amazon Bedrock), this failure means the server hasn't found the model. These providers usually need no setup for a model newer than the server's release, since the server looks in the provider's model list. Two causes are worth checking:

* **The list is unreadable.** On `bedrock`, check the list permissions and `inference.list_models`. On `anthropic`, a gateway in `ANTHROPIC_BASE_URL` might not serve the list. A model entry lets the server use the model without the list.
* **Amazon Bedrock lists the model under another ID.** Map the model ID.

After changing a setting, restart the servers.